**Reaching MCP servers through the company identity provider**

An organization can control access to Model Context Protocol (MCP) servers centrally by having employees connect through its identity provider (IdP), the system that enforces policy across its applications. The MCP authorization extension that provides this is Enterprise-Managed Authorization. It takes effect only where the MCP client explicitly supports it, and client support varies.